Every morning, the operations manager at an online language school wants to see how the school's video lessons were used, day by day. The lessons run on Zoom's Video SDK, and Hana, the engineer on call, is asked to find the right request. The Zoom Video SDK API has one for this: `GET /videosdk/report/daily` gets the daily usage report. Its operation ID, the name the OpenAPI document gives the operation, is `vsdkReportDaily`. Joined to the base URL, the request is:

```
GET https://api.zoom.us/v2/videosdk/report/daily
```

Hana finds it among the five Video SDK Reports operations in `video-sdk-api.md`, the endpoint inventory in the partner-built Zoom plugin's rest-api skill. That inventory notes that scope names are set per operation and are often granular, so she confirms them on the API Hub page before writing the job.